**Some of our developers run older Claude Code clients. Will unfamiliar relevance fields break the marketplace for them?**

No. At load time, Claude Code ignores unknown fields under `relevance` and under `relevance.signals`, the parts of a `marketplace.json` plugin entry that define when the plugin gets suggested. An older client that meets a relevance field it doesn't recognize still loads the marketplace.

That tolerance covers unrecognized fields only. A field that the client does recognize, but whose value goes over its limit, invalidates the whole plugin entry, and users can't install that plugin from the marketplace until the value is fixed.